**Salesforce Bulk API 2.0**

Bulk API 2.0 is the Salesforce interface for loading or exporting tens of thousands to millions of rows. It is asynchronous. The API reference in the `salesforce-api` skill of Anthropic's claude-tag-plugins repository describes the sequence as creating a job, uploading data or waiting, polling, and then downloading the results. Loads are handled by ingest jobs and exports by query jobs, each with its own creation endpoint:

```
POST /jobs/ingest
POST /jobs/query
```